**The lowest-cost way to slim an agent's context**

A founder running a price-monitoring agent on a tight budget wants to shrink its context without paying for extra model work. The agent makes many API queries, and the responses fill the window.

The Claude API has first-party support for three context-engineering primitives. Compaction distills the window into a model-generated summary. Memory lets the agent write notes to persistent external storage. Tool-result clearing drops old tool results while keeping the record of each call.

Tool-result clearing is the cheapest of the three. It has no inference cost, because it is just a mechanical edit to the message list: old `tool_result` blocks become short placeholders. It suits the founder's agent because API queries can be repeated whenever a cleared result is needed again. The founder enables it with the `clear_tool_uses_20250919` context edit.